# How to Print Anthropic Python SDK Spans to the Console with OpenTelemetry

OpenTelemetry describes work as spans, each of which records one operation. A tracer provider is the object that creates spans and passes them to processors and exporters. The Anthropic Python SDK can emit spans for its calls to the Claude API, and printing them to the console is a quick way to see them.

**Step 1: build the provider.** Import `TracerProvider` from `opentelemetry.sdk.trace`. Both `SimpleSpanProcessor` and `ConsoleSpanExporter` come from `opentelemetry.sdk.trace.export`. Wrap the exporter in the processor and add the processor to the provider.

**Step 2: register it.** Call `trace.set_tracer_provider(provider)`, where `trace` is imported from the `opentelemetry` package. Do this before the first SDK call that you want traced.

**Step 3: use the client normally.** With a provider registered, a plain `Anthropic()` client produces spans. No `open_telemetry` argument is required.

```python
from anthropic import Anthropic
from opentelemetry import trace
from opentelemetry.sdk.trace import TracerProvider
from opentelemetry.sdk.trace.export import ConsoleSpanExporter, SimpleSpanProcessor

provider = TracerProvider()
provider.add_span_processor(SimpleSpanProcessor(ConsoleSpanExporter()))
trace.set_tracer_provider(provider)

client = Anthropic()
message = client.messages.create(
    model="claude-opus-5-6",
    max_tokens=1024,
    messages=[{"role": "user", "content": "Hello, Claude"}],
)
```

Running this script sends one message to `claude-opus-5-6` and prints the span for the `messages.create` call.

**Step 4 (optional): exclude a client.** If the same process has a second client whose calls should produce no spans, construct it with the option set to `False`:

```python
quiet_client = Anthropic(open_telemetry=False)
```

That setting applies to `quiet_client` alone, so `client` keeps emitting spans.